Deciding when a language migration is finished takes a mechanical test, according to the Claude Code Migration Kit, and without one there is no exit condition. The kit treats the old program as an executable spec, so what is needed is a way to query that spec and hold the ported code to identical terms. The right time to build it is before any translation, when the old code is still running and no port can bias the result. That single harness is what `prompts/00b-judge-setup.md` calls the judge.